Which product you use determines where to begin with tunneling to your MCP servers. Claude Enterprise customers turn to the separate "MCP tunnels in Claude Enterprise" guide. Developers on Claude Platform have to ask for access first, using the form at https://claude.com/form/mcp-tunnels, because the Claude Platform feature, MCP tunnels, is offered as a research preview.